`process_large_pdf(pdf_path, chunk_size=10)` is the memory-management example in the pdf skill's REFERENCE.md, in Anthropic's anthropics/skills repository. Using pypdf, it steps through the document `chunk_size` pages at a time, caps each chunk's end with `min(start_idx + chunk_size, total_pages)`, and creates a new `PdfWriter` for every chunk. Each chunk is written to a numbered file, `chunk_{start_idx//chunk_size}.pdf`.

```python
from pypdf import PdfReader, PdfWriter

def process_large_pdf(pdf_path, chunk_size=10):
    reader = PdfReader(pdf_path)
    total_pages = len(reader.pages)

    for start_idx in range(0, total_pages, chunk_size):
        end_idx = min(start_idx + chunk_size, total_pages)
        writer = PdfWriter()

        for i in range(start_idx, end_idx):
            writer.add_page(reader.pages[i])

        with open(f"chunk_{start_idx//chunk_size}.pdf", "wb") as output:
            writer.write(output)
```